A bookkeeper at a small crypto fund has a spreadsheet of transactions to load into TRES Finance all at once. She works in Claude Code and wants to know whether something already spells out what each column must be called, so that she doesn't have to guess.

The tres-upload-tx-header-validation skill does. It belongs to the TRES Finance plugin for Claude Code, the official TRES Finance plugin for blockchain accounting workflows, ledger management and transaction analysis. The plugin sits in the tres-finance-plugin folder of the anthropics/claude-plugins-community repository on GitHub, and the skill's file is `tres-finance-plugin/skills/tres-upload-tx-header-validation/SKILL.md`. What the skill supplies is the exact set of column header names that the TRES Finance bulk transaction CSV upload requires, starting with `Year`, `Month`, `Day` and `Time` and ending with `Function Name` and `Method ID`.